**PDF-to-image conversion in "Using Haiku as a sub-agent"**

"Using Haiku as a sub-agent," a Claude Cookbook recipe written in Python, does not run Apple's financial statement PDFs through a traditional PDF parser. It converts each PDF into base64-encoded PNG images and passes those images to its Claude Haiku 5.5 sub-agents. The reason is the content of the files: they are full of tables, which traditional PDF parsers find hard to handle. A helper function named `pdf_to_base64_pngs` performs the conversion and returns a list of encoded images.